Compaction is a beta Claude Platform feature on Amazon Bedrock in general, but several of its forms are undocumented there for Claude Fable 5.2 and Claude Mythos 5.2. Anthropic's docs list neither model on Bedrock for on-demand compaction, background compaction, keep-tail compaction or the tool runner compaction helper. Code that calls these models through Bedrock, which serves them only on the `bedrock-runtime` endpoint, shouldn't count on any of the four.